**My manifest's version looks valid, so why is `manifest_version` null or different?**

*Auditing our Claude Enterprise plugins: some old versions show null, and a repo-synced one shows a number that isn't in its manifest.*

The Claude Plugins API has a rule for each case. `manifest_version`, the display form of a plugin manifest's `version`, is `null` for any version stored before claude.ai began recording the field in August 2026, however well-formed the manifest is. For a synchronized plugin, one that gets its versions from a repository, the `version` in its `marketplace.json` entry can take the place of the manifest's `version`. Check the old versions' `created_at` dates, and compare the synced plugin's number with its `marketplace.json` entry.